An integration whose web searches get no code-based filtering may be declaring the older tool version. Dynamic filtering, which lets Claude 4.6 and later models (Fable and Mythos included) filter results with code ahead of the context window, is supported by `web_search_20260209` and newer Claude API versions, for example the one below. The previous version remains available without that feature, and its type is `web_search_20250305`.

```json
{ "type": "web_search_20260318", "name": "web_search" }
```